The completion checklist of the Default Attack Surface Reduction stage in the Claude Security plugin's attack-surface-analysis skill sets terms for gates, the patches that put unused default-reachable code out of reach. Each gate either fixes an ordering itself or uses the platform's smallest native always-on mechanism, and none brings a framework of its own. Gate patches must be drafted and adversarially reviewed. A regression suite covering all basic default functionality is delivered as regression.patch with how to run it, and every gate is reported as unverified.